**List User Activity: conversation and artifact counts**

List User Activity, an endpoint of the Claude Enterprise Analytics API, reports Chat and Cowork unified activity in the `chat` and `sessions` objects of `chat_cowork_unified_metrics`. With the session rule of November 20, 2026, it counted a chat in `chat.distinct_conversation_count` on each day the chat got a message, even a message that counted in `sessions`. That figure could therefore be higher. Artifact counts could move between the two objects as well.